**Why the upgrade from `coordinator` is a single request**

Nothing from the old block is merged in when a Claude Managed Agents (beta) agent changes its `multiagent` type: any member missing from the request takes its default. For that reason the new configuration is written out in full and sent once. The delegates listed under `agents` keep their entry forms (ID string, agent reference or `self`) but now sit in `subagents.predefined_agents`. An advisor, the model the agent consults mid-turn, leaves the list and becomes `advisor: {"type": "enabled", "model": ...}`. All of it goes under type `multiagent_20261001` in one `agents.update()` call.